**Q: For a complicated feature, should I just describe it to Claude Code and let it start editing?**

Start in plan mode instead, where you and Claude work out the plan before implementation begins. Press **Shift+Tab** in Claude Code to cycle into it. The Claude Code team at Anthropic advises pouring your effort into the plan so that Claude can one-shot the implementation, meaning carry it out in a single pass. The typical flow has four steps:

1. Enter plan mode.
2. Refine the plan.
3. Switch to auto-accept edits.
4. Let Claude execute.